A graduate student in education technology is writing a paper and wants a clear example of where AI sits in a company's workflow and where people take over. Super Teacher, which makes an AI tutor for elementary schools, uses Claude in two distinct ways, according to Anthropic's case study. In software development, Claude generates initial code for educational games and interactive components, and human engineers review that code before deployment. In content creation, Claude provides first drafts of lessons, and experienced teachers transform them into engaging learning experiences. Both tracks share a structure: Claude produces the starting version, and a person with the relevant expertise handles it before anything reaches a child.